**Code review: a teammate's notes for testing effort levels in Claude Code**

A teammate wants to measure how the effort level, the setting for how hard the model works, changes token use in Claude Code. These are the notes submitted for review:

```bash
# inside our project repo
claude
# /effort low, paste prompt
# /effort max, paste prompt again
# /usage at the end
```

**Comment 1: one session cannot hold the comparison.** `/usage` reports a token total for the session you are in, so a single reading at the end gives no figure per level. Use three fresh sessions instead, one each at low, default and max. In each one, run `/usage` once Claude hands the work back, note the token total, and run `/exit` before launching the next.

**Comment 2: move out of the repo.** Every run belongs in its own empty folder, created somewhere outside any repository.

**Comment 3: prefer the launch flag to `/effort low`.** A level from low through xhigh that is set with `/effort` persists into the next session, so a later run could start at a level left over from an earlier one. The `--effort` flag applies to one session only. Max is treated differently: Claude Code keeps it session-only unless it is set through the `CLAUDE_CODE_EFFORT_LEVEL` environment variable.

**Suggested replacement for the low and max runs:**

```bash
mkdir effort-low && cd effort-low && claude --effort low
cd .. && mkdir effort-max && cd effort-max && claude --effort max
```

The notes also omit a default run. Add one in its own folder, and use `/effort auto` there so that it starts at the model's default rather than an inherited level.